An application that sends JSON schemas to Claude Haiku 5.5 does not drift onto a model newer than Claude 5.5 by accident. A Claude API request with a structured outputs schema crosses from Claude 5.5 or earlier (or Claude Mythos Preview) to a later model only when the developer writes out the later model's name. Relying on a model alias leaves the request where it is, and so does `fallbacks: "default"`. The name has to appear in `model` or in an entry of `fallbacks`, the server-side fallback parameter.